During games, a fantasy-football app pushes thousands of one-line captions that are stale within seconds. On Tuesdays it also writes each league a recap that should read well without keeping users waiting. Running both jobs on one model leaves the developer unhappy with one or the other.

Claude Platform has a model for each. Claude Haiku 5.5 (`claude-haiku-5-5`) is the fastest Claude model and targets high-volume, latency-sensitive tasks, which describes the captions. Its prices start from $0.10 per million input tokens and from $0.50 per million output tokens. Claude Sonnet 5.6 (`claude-sonnet-5-6`) offers the best combination of speed and intelligence for everyday tasks such as the recaps, at $2 per million input tokens and $10 per million output tokens. For 10 million input and 2 million output tokens, Sonnet 5.6 costs $40, and Haiku 5.5 starts from $2.